**Q: My understanding is that closing a matter in the commercial-legal plugin archives it and doesn't erase anything. Is that correct?**

That's correct. In the commercial-legal plugin of Anthropic's claude-for-legal repository, `/commercial-legal:matter-workspace close <slug>` never deletes a matter. It moves the matter's folder from `matters/<slug>/` to `matters/_archived/<slug>/` and logs the close date in `history.md`, the matter's dated log. The `matter-workspace` skill states that archiving is not deletion and that closed matters remain readable for retention and conflicts purposes. For example:

```
/commercial-legal:matter-workspace close zenith-renewal
```

This call moves `matters/zenith-renewal/` to `matters/_archived/zenith-renewal/`, where the files can still be read although the matter is no longer active.